**Q: If an MCP client's metadata says it supports the `refresh_token` grant, my authorization server can trust that and hand over a refresh token, correct?**

Not necessarily. Client metadata is self-reported, and SEP-2207 warns that a malicious actor could register a client claiming `refresh_token` grant support just to obtain long-lived tokens. This Model Context Protocol (MCP) proposal, created on 2026-02-04 and now Final, says Authorization Servers MAY use a risk-based assessment step to apply additional restrictions instead of relying solely on metadata claims when deciding whether to issue refresh tokens. The examples it gives are domain allowlists, reputation checks and verification requirements. The wording is MAY, so these controls are optional. SEP-2207 preserves the design as accepted, and the current MCP specification governs actual requirements.